**Exact hosts in the road trip planner's allowlists**

The road trip planner quickstart in anthropics/claude-quickstarts lists exact hosts in both of its Claude Managed Agents allowlists: the environment's `networking.allowed_hosts`, which limits what the sandbox can reach, and each credential's `networking.allowed_hosts`, which limits where its secret may replace the placeholder. The reason for avoiding patterns is that a wildcard on the credential would let the real key be substituted on a host that was not intended.